`BetaDomainAlreadyExistsErrorDetails` is an error-details object in the beta Claude Tag API with the `error_code` value `domain_already_exists`. It also carries `domain_id`, a string holding that Bundle Domain's identifier, which starts with `apr_`. The two other domain error objects are `BetaDomainLimitExceededErrorDetails`, with `domain_limit_exceeded`, and `BetaDomainReadOnlyErrorDetails`, with `domain_read_only`; for these only `error_code` is listed.